A team deciding which project to try first on a new model might reach for an easy task. With Claude Fable 5, the advice runs the other way: choose something more difficult than earlier models were trusted with. The model then handles three steps, which are working out the scope, putting clarifying questions to you, and doing the work. Teams seeing the best outcomes point Claude Fable 5 at their hardest unsolved problems.